Luis generates Claude Code settings for his game studio's build machines from a spreadsheet of secrets, where labels look like `build-token` and `2FA_SEED`. He also wants to switch one variable from placeholder treatment to outright removal, and wonders whether he must strip its extra fields first.

Two rules of `sandbox.credentials.envVars`, the Claude Code setting that denies or masks environment variables for sandboxed commands, answer him. First, an entry's `name` must start with a letter or underscore and contain only letters, digits, and underscores. `build-token` fails on the hyphen and `2FA_SEED` on the leading digit, while `BUILD_TOKEN` is a valid name.

Second, Claude Code accepts but ignores the mask fields on a `deny` entry. Luis can change the mode and leave the rest, and `injectHosts` below has no effect:

```json
{ "name": "BUILD_TOKEN", "mode": "deny", "injectHosts": ["api.github.com"] }
```